The real entry point, the real prod API or endpoint, and a thin test-mode wrapper are the invocation choices for an eval runner in the claude-api skill's build-eval workflow. The entry point is called directly. The prod endpoint is hit with test or mock user IDs, so real code runs while activity is attributed to a test account, isolated and easy to clean up. The wrapper mocks only prod-touching dependencies (DB writes, outbound emails, external side effects) and leaves the rest real. The pick is whichever is closest to production while safe to run N times in a row.